**Memo to the Go and C# teams: building the worker admin tool**

You are writing the admin tool for our self-hosted workers on Claude Managed Agents (beta, header `managed-agents-2026-04-01`). Most snippets circulating internally are in other languages, so here is how they translate.

*Method names.* Your SDKs capitalize the path: `client.Beta.Environments.Work.Stats()` reads the queue and `client.Beta.Environments.Work.Stop()` stops a session. Python, TypeScript and Ruby write `client.beta.environments.work.stats()` and `.stop()`. Java and Rust write `client.beta().environments().work().stats()` and `.stop()`. PHP writes `$client->beta->environments->work->stats()` and `->stop()`. From a shell, use `ant beta:environments:work stats` or `ant beta:environments:work stop`.

*Forcing a stop.* To mark a work item `stopped` without the worker's confirmation, C# sets `Force = true`. Go nests the flag:

```go
BetaSelfHostedWorkStopRequest: anthropic.BetaSelfHostedWorkStopRequestParam{Force: anthropic.Bool(true)}
```

The equivalents are `force=True` in Python, `.force(true)` in Java and Rust, and `--force` in the CLI. Label the option honestly: in-flight tool calls continue until the worker's next heartbeat picks up the stop.

*Empty queues.* `OldestQueuedAt` is the timestamp of the oldest item that is unclaimed, or claimed and unacknowledged. The JSON name is `oldest_queued_at`, and Java and PHP use `oldestQueuedAt`. When no item qualifies, Go returns `""`, so test for that before parsing. The JSON value is `null`, which appears as `None` in Python and Rust, `nil` in Ruby and `Optional.empty()` in Java.

*Keys.* Stats and stop work with the organization API key or the environment key. Use the organization key and deploy the tool away from the worker host, where `ANTHROPIC_API_KEY` would be exposed to agent tool calls. List Work Items is different: it rejects the organization key, so send `Authorization: Bearer $ANTHROPIC_ENVIRONMENT_KEY`.